**A mixed estate and one question about control**

Ingrid is the infrastructure lead at a regional retailer. The company has internal APIs, resources in AWS, analytics in Google Cloud, and a partner portal behind its own OAuth server. Before letting Claude in Slack touch any of it, she asks what can be connected and who sets the limits.

Claude Tag's Federated agent access, in which Claude presents a short-lived signed token, offers four connection types:

- **Gateway**: a service you run in front of internal APIs.
- **AWS role**: AWS APIs under a role you govern with IAM.
- **Google Cloud identity**: Google Cloud APIs under an identity you govern with IAM.
- **Authorization server**: your OAuth 2.0 server issues access tokens for your APIs.

Whichever type Ingrid picks, the system on her side decides what the agent may do in her systems. Each type has its own setup page.